A developer who wants a Claude Code session written up as a runbook, spec, or readout can just ask for it. Terminal users receive a link that opens the document on the web, and desktop users see it appear in the side panel. The same feature is reachable from Claude on web and desktop, and from the iOS and Android Claude app, which supports asking for a document, editing it, and full-screen viewing through the Artifacts tab. That feature is Claude Docs.